Turning the server off too early in an upgrade of self-hosted Claude Managed Agents costs data. As the maintenance window opens, your first job is to stop running work, and the server has to stay up until the sandboxes have stopped. Reverse that order and the sandboxes lose whatever they haven't yet saved of their memory store files.